Access might need setting up in advance when a company uses a cloud platform and wants its customers to apply to Anthropic for zero data retention (ZDR). For that reason, a conversation with the account team should precede acceptance of the Platform Zero Data Retention terms. Using a cloud platform doesn't change where each end customer's user profile and enrollment link originate: the company still makes them from an organization on the Claude API.